To decide which cost changes are worth pursuing, a developer on the Claude API needs to know the most each one could possibly save. The answer comes from isolating the slice of the bill a given change can reach and treating the saving on that slice as a maximum. Done for prompt caching, for batch processing, for input hygiene (removing or deferring unneeded input) and for effort or model changes, this yields the four savings ceilings that a cost review usually compares.